`audit-progress` is a skill in XMemo, the Claude marketplace plugin that gives Claude a user-owned memory shared with other AI tools. The skill audits implementation or project progress, comparing it with the approved XMemo plan, the checkpoint (a saved working state), decisions, and current evidence. Its description names, as one case for using it, the moment when Claude must verify another agent's completion report.